Two requests open at the same time is what an application should expect when it summarizes history without pausing the chat on the Claude API. One carries the current turn, and the other produces the summary. The summarizing call is charged against rate limits in the same way as a regular request, so capacity planning should include it. This overlap is a property of background compaction, the beta pattern also called async compaction.